**Upgrading to filtered fetches: will my `max_uses` logic still hold?**

*We cap fetches on the Messages API and plan to move from `web_fetch_20250910` to `web_fetch_20260318`. The counting works the same way, I presume?*

Only for direct calls. The newer version supports dynamic filtering, in which Claude 4.6 and later models and Claude Mythos Preview write code that trims fetched content. That code runs on the code execution tool, and fetches made from it differ in two ways. First, going over `max_uses` from code execution ends the code execution run with an error, whereas a direct call returns `max_uses_exceeded` in a `web_fetch_tool_result`. Second, when a turn spans several requests, fetches that Claude ran from code execution in the earlier requests aren't counted against the limit. Direct fetches from those earlier requests are counted.